**What exactly does Anthropic keep stable if I stay on one Claude API version?**

Two things are preserved for any given version, meaning the date you send in the `anthropic-version` header: the existing input parameters and the existing output parameters. A parameter you send today under that version keeps existing, and so does a parameter you read from the response.

Anthropic's broader commitment carries a condition. Generally, it will not break your usage if you use the Claude API as documented in the API reference.

Preservation does not mean nothing moves. Within the same version, Anthropic may add optional inputs, add output values, add variants to enum-like output values, and change the conditions for specific error types.